A customer's team looking in their own bucket for readable copies of prompts and responses will find them only for some Claude requests, namely those that led to a Safety Case. Safety Cases are the records that the team reviews for traffic a platform sends on the customer's behalf. A request that never leads to one leaves no such readable copy in the bucket. Enterprise Frontier Safeguards (EFS) calls these copies Transcripts.